**My MCP proposal's technical design is solid, so I was going to keep the "why" part to a line or two and leave out the pushback I got. Fine?**

Both shortcuts would hurt you. In a Model Context Protocol (MCP) Specification Enhancement Proposal (SEP), an insufficient Motivation section is by itself grounds for rejection, however good the design is. The pushback belongs in the Rationale section, which records the alternatives considered, the objections raised and the evidence of consensus. Recording dissenting opinions is part of the author's responsibility.

Check the technical part against its own bar too: the Specification section must be detailed enough for independent, interoperable implementations.